**Briefing: knowledge bases and project trackers in Enterprise Search**

Enterprise Search, a plugin in Anthropic's knowledge-work-plugins GitHub repository, runs one query across a user's connected tools and synthesizes the results into a single answer with source attribution. These questions concern two of its connector categories.

*Which knowledge base servers are included?*
Two are included under the `~~knowledge base` placeholder: Notion and Guru. The plugin's CONNECTORS.md file names Confluence and Slite as other options for the category.

*Which project tracker servers are included?*
Under `~~project tracker`, the included servers are Atlassian (Jira/Confluence) and Asana. Linear and monday.com are the other options.

*Where does Confluence appear?*
It appears in both categories, with a different status in each. For the project tracker, it is named as part of the included Atlassian server, alongside Jira. For the knowledge base, it is listed among the other options and not among the included servers.

*Why does search output carry labels with two tildes instead of product names?*
The plugin makes extensive use of `~~category` references as source labels, for example `~~chat:` and `~~email:`. CONNECTORS.md states that these are intentional. They "represent dynamic category markers that resolve to whatever tool is connected." A reference to `~~knowledge base` therefore resolves to Notion for a user who has connected Notion and to Slite for a user who has connected Slite. In the same way, `~~project tracker` resolves to Asana, Linear or whichever tracker is connected.